**Checking what an MCP client sends back on retry**

When an MCP (Model Context Protocol) server asks for more input during a request such as `tools/call`, the client gathers that input and retries the request with the answers attached. The server is expected to verify those answers: they should form a well-shaped object, and their contents should parse correctly. The object being verified is called `InputResponses`, and the exchange is the Multi Round-Trip Requests (MRTR) pattern. Specification version 2026-07-28 states this validation at the SHOULD level for servers.